`AgentToolContext`, when given both `client` and `session_id`, downloads the skills attached to an agent into a self-hosted Claude Managed Agents sandbox. Each skill goes to `{workdir}/skills/<name>/`, and the download happens before tool calls begin. With `workdir` set to `/workspace`, for instance, the skills sit under `/workspace/skills/`. The SDK and the `ant` CLI both mark downloaded skill files executable automatically. A download routine you write yourself must set those permissions on its own.